Recording spans, nesting them under application spans, and sending the `traceparent` and `baggage` headers are three separate jobs when the Anthropic TypeScript SDK is traced with OpenTelemetry. A complete setup covers them with three global calls, all reached through `@opentelemetry/api`: `trace.setGlobalTracerProvider(provider)`, then `context.setGlobalContextManager(...)`, then `propagation.setGlobalPropagator(...)`. Timing matters for the tracer provider, so put its registration ahead of the earliest request that you want in a trace.

```typescript
trace.setGlobalTracerProvider(provider); // ahead of the first traced request
context.setGlobalContextManager(new AsyncLocalStorageContextManager()); // nesting
propagation.setGlobalPropagator(
  new CompositePropagator({
    propagators: [new W3CTraceContextPropagator(), new W3CBaggagePropagator()],
  }),
); // headers

const client = new Anthropic();
```